Gaps in a prompt are easier to spot from an outsider's view. Someone who has never used a given Claude Platform app, asked to write its appointment reminder with nothing but the prompt, might ask who the message is from, how long it can be, or whether to mention the treatment. Whatever would puzzle that person will also puzzle Claude. Sorting those questions into context, output format, and constraints, then answering each in its place, is the practice of asking what a colleague would ask.